**My reno info is scattered across a spreadsheet, photos and a style guide. Don't I have to merge it by hand before Claude can write something for contractors?**

No. Claude can synthesize information from multiple formats, including spreadsheets, images, and style guides, into a single structured document. For a renovation, ask it for a contractor brief, which is a document you send out to get accurate bids.

Spell out what the brief should contain: the style breakdown, the selected materials with specs and sources, the budget allocation by category, must-haves versus flexible items, and key questions about the contractor's experience with those specific materials. Tell Claude that the document is meant to be sent to contractors for bids.